`earnings-preview-single`, the S&P Global plugin skill that generates an equity research earnings preview for one company, sets a fixed order of work under what it calls its Critical Rule. All research and data collection, which make up Phases 1-5 of the skill's workflow, must be complete before any part of the report is written.